**Using a complexity score you already have**

Suppose your application already rates each incoming task as simple or complex. That rating can decide which tasks get a reminder to consult the advisor model when you use the beta advisor tool on Claude's Messages API. Reminding every executor run raises the advisor call rate, so even trivial jobs may trigger an unnecessary consult. Making the reminder conditional on the complexity signal limits this, as does postponing it to a later turn. The reminder being gated here is the mid-conversation nudge.